**My LBO has a circular interest calculation on purpose. Won't the audit-xls skill treat any circular reference as an error to remove?**

No. The audit-xls skill in the earnings-reviewer plugin of anthropics/financial-services distinguishes intentional loops from unintentional ones in its model scope, the whole-workbook audit. It describes the loop interest → debt balance → cash → interest as a common intentional circular reference in LBO and 3-statement models. Where the circularity is intentional, Claude is told to verify that an iteration toggle exists and that it works. Where it is unintentional, the instruction is to trace the loop and flag how to break it. For a deliberate interest loop like yours, the toggle is what gets examined.